`hostContext.containerDimensions` gives the size, in pixels, of the container that holds an MCP App view in Claude. A view is one rendered instance of the app's UI, and it should pick its layout from this value. In `fullscreen` mode the fields are `width` and `height`, once Claude has measured the container. In `inline` mode they are `width` and `maxHeight`. This TypeScript uses the MCP Apps SDK, with `app` as the view's `App` instance, to apply a compact layout under 600 pixels:

```ts
const size = app.getHostContext()?.containerDimensions;
document.body.classList.toggle("compact", !!size && "width" in size && size.width < 600);
```